**Logging guidance for file frames in Inference hooks**

File frames, the requests that Inference hooks sends to an AI security server about uploads, have three fields able to hold personal data. `actor` can include an `email_address`, `file_name` is the name attached to the upload, and `content` can carry the whole file. All three should stay out of general-purpose logs. Only Claude Enterprise organizations can use Inference hooks, and only those with **Check files** on receive these frames, since they belong to the beta file checks.